# Decision guide: where guidance belongs in Claude Managed Agents

An agent built on Claude Managed Agents can get its instructions from a prompt or from a skill. These questions help place a given piece of guidance.

**Is the guidance needed once?** Write it in a prompt. Prompts are instructions at the level of a conversation, and they fit one-off tasks.

**Does it recur across conversations?** Make it a skill: a reusable resource on the filesystem that packages workflows, context and best practices for a domain. Skills are loaded on demand, which spares you from restating the guidance each time, and the agent draws on them automatically when the task calls for them.

**How should the skill reach the agent?** There are two options:

- List it in the `skills` array of the agent definition.
- Keep it in a GitHub repository and mount that repository on the session, from which the skill is loaded.

The repository route suits skills that live in your codebase. The array route suits skills that should travel with the agent definition.

**How many skills can be used?** The cap is 500 per session. It is not a separate allowance for each agent, because skills are counted once across all the agents of the session.

**Which requests need a beta header?** Agent creation does, and the value is `managed-agents-2026-04-01`. Calls to the separate Skills API for managing custom skill definitions need none, as that API is out of beta.